Dense forest environments are the stated inspiration for one earth-toned theme in Anthropic's GitHub repository anthropics/skills. The look is meant to be natural and grounded, and it goes by the name Forest Canopy. It belongs to theme-factory, one of the repository's skills (folders of instructions, scripts and resources that Claude loads as needed), and its definition is kept at `skills/theme-factory/themes/forest-canopy.md`.